**`SDKRateLimitInfo` and `SDKRateLimitEvent`**

`SDKRateLimitInfo` and `SDKRateLimitEvent` are two types that were added to the SDK in the Claude Code 2.1.45 release of February 17, 2026. They enabled SDK consumers to receive rate limit status updates. The information in those updates included utilization, reset times and overage information.